# Pairing session: reading three proxy log lines on an MCP tunnel

Priya operates a Claude Enterprise MCP tunnel on Docker Compose, and Tomas owns the MCP server behind its new route, whose internal URL uses `docs-mcp.example.corp:8080`. The proxy is the container that forwards connector requests to that server. Their steps would apply to a research preview tunnel in claude.ai only on release 3.0.0 or later.

**Tomas:** The log shows `DNS lookup failed`, but the name resolves on my laptop.

**Priya:** We need to test from the proxy's container, or from its pod on Helm. For this message and for `upstream connection failed`, the checks are the route's host and port, DNS, and any firewall or network policy. Here it is: the route's host has a typo.

**Tomas:** Corrected and applied. Now I see `request completed` with status 421.

**Priya:** That's your server refusing the `Host` header. It carries the host and port from the route's internal URL, so add `docs-mcp.example.corp:8080` to the server's allowed hosts.

**Tomas:** Done. The status is 307 this time. My server redirects `/mcp` to `/mcp/`.

**Priya:** Then the connector URL has to end in `/mcp/`. For 301, 302, 307, or 308, the connector URL takes the final path, and a trailing slash counts as part of it.

| Log line | Where the change went |
| --- | --- |
| `DNS lookup failed` | The route's host |
| `request completed`, 421 | The server's allowed hosts |
| `request completed`, 307 | The path in the connector URL |